**Platform case: confirmation plus terms**

The Platform Zero Data Retention terms are one of two requirements for a platform that offers Claude to its own customers and wants Claude Opus 5.6 under legacy zero data retention (Legacy ZDR). The other is the account team's confirmation that the platform is eligible. Accepting the terms is unnecessary when terms the platform signed earlier cover the model. It is also unnecessary for non-promptable offerings, provided the account team confirms that the platform has only offerings of that kind.